Is streaming switched on with a flag in Ruby? With the Anthropic Ruby SDK for the Claude API it is not; the choice of method decides it. Adding the flag, as in `client.messages.create(..., stream: true)`, ends in an `ArgumentError`. The fix is to call a different method, and there are two to pick from depending on the request:

- An ordinary request streams through `client.messages.stream`.
- A request that needs beta features streams through `client.beta.messages.stream(..., betas: [...])`.

Both methods return a stream with the same helpers, including `text` for the text pieces and `accumulated_message` for the final message.